**Suppose an agent pokes around inside its production container and finds the credential. How much of our self-hosted Claude Managed Agents server does that expose?**

It comes down to which credential you put there. The environment key, `ANTHROPIC_ENVIRONMENT_KEY`, is accepted for every session in the environment. The work item's secret is accepted for that one session only.

A per-session production container should therefore authenticate with the work item's secret and never receive the environment key. Store the secret in a file that only the container's user can read, and set `ANTHROPIC_WORK_SECRET_FILE` to that file's path. Set up this way, the worker credential in the container gives access to its own session and no other.